Noor trains new staff at a marketing agency to use Claude.ai. Her workshop covers skills and artifacts that call Claude's API, and before revising her slides she wants to know whether either organization setting has moved since she wrote them.

An administrator can look this up in the Compliance API activity feed at `GET /v1/compliance/activities`. Settings changes appear as `claude_organization_settings_updated` activities, each with an `updates` array. Two entry types matter to Noor: `skills_enabled` records a change to the Claude.ai skills setting, and `claude_api_in_artifacts_enabled` records a change to the Claude API in Artifacts setting. Both report `previous_value` (before) and `current_value` (after) as booleans or null.

```json
[
  {"type": "skills_enabled", "previous_value": false, "current_value": true},
  {"type": "claude_api_in_artifacts_enabled", "previous_value": true, "current_value": false}
]
```